Priya's laptop holds a database MCP server, two plugins and a linter she installed by hand. She hands a migration task to a Claude project, and the thread reports that it has none of them.

Projects, in public beta on Pro, Max, Ultra, Team and Enterprise plans, let Claude coordinate related work by starting a thread for each task. A thread is a cloud session unless you let Claude run it on your computer. Cloud threads don't have the skills, MCP servers, plugins and tools that are installed only on your machine, which explains what Priya sees.

She has two routes. A thread that Claude runs on her machine through Remote Control uses what's installed there. Otherwise she equips cloud threads by enabling skills and plugins for her claude.ai account, connecting MCP servers as connectors on that account, and installing command-line tools in the cloud environment's setup script.